A consultant who advises mid-sized companies on security tooling gets a question from a client adopting Claude: which kinds of products in their existing lineup might be able to receive data about Claude usage?

Anthropic's announcement dated May 21, 2026 describes integrations built on the Claude Compliance API, which gives security and compliance teams programmatic access to Claude conversation content and activity events. It says integrations are available from over 100 providers across these categories:

- DLP (data loss prevention)
- SASE (secure access service edge)
- data security
- SIEM (security information and event management) and security operations
- identity
- eDiscovery
- AI security posture management
- AI observability and telemetry infrastructure

The consultant can compare the client's products against these eight categories, then confirm each specific vendor in the full partner list in Anthropic's Help Center.